**Q: On Claude Haiku 4.5, at what point does the reasoning behind a tool call stop using up my context?**

It stops when the next `user` turn begins. Claude Haiku 4.5 strips previous thinking blocks, as do earlier Haiku models, Opus models before Claude Opus 4.5 and Sonnet models before Claude Sonnet 4.6. On these models the timing has two stages.

While you post the `tool_result`, the thinking block that accompanied the tool request is still input. You return it unmodified with its signature, and it counts toward the context window. Once the cycle is complete and a new user message arrives, the Claude API drops that block automatically, even if you pass it back, and its tokens leave the context window count.